**`thinkingTokens` on `ModelUsage`**

`thinkingTokens` is an optional number on `ModelUsage`, the per-model usage type in result messages of the Claude Agent SDK for TypeScript. It counts the thinking tokens that the model generated and requires Agent SDK v0.3.257 or later. Those tokens are already part of `outputTokens`, so adding the two fields is wrong. The field stays absent until a turn runs on a Claude Code version that records it, which means a resumed session started on an earlier version shows only a partial count.

```typescript
// Fields of ModelUsage
outputTokens: number;
thinkingTokens?: number;
```